**Full tool list for the Cloudglue plugin for Claude?**

The Cloudglue plugin, made by Aviary Inc. and listed in the Claude marketplace, provides ten tools:

- `list_collections`
- `list_videos`
- `describe_video`
- `extract_video_entities`
- `get_video_metadata`
- `retrieve_summaries`
- `search_video_moments`
- `search_video_summaries`
- `segment_video_camera_shots`
- `segment_video_chapters`

Two of the names begin with `list_`, two begin with `search_video_`, and two begin with `segment_video_`. The other four are `describe_video`, `extract_video_entities`, `get_video_metadata` and `retrieve_summaries`. The plugin as a whole is for analyzing, searching, and extracting structured data from video collections using Cloudglue's video understanding platform.